A game studio localizes its dialogue with one lead agent on Claude Opus 4.8 and several per-language subagents. The team plans to move the subagents to Claude Sonnet 5, and a reviewer objects: the writers inject glossary changes during a session, and Claude Sonnet 5 is known not to support that.

In Claude Managed Agents the plan is safe on this point. Glossary changes travel as `system.message` events, which append system-level context mid-session. Such an event lands on the primary thread only, so only the agent's primary model is checked. Claude Opus 4.8 supports it, and the subagents' models play no part in the decision.

The reverse arrangement fails. With Claude Sonnet 5 as the primary model, the event is rejected with `model_does_not_support_mid_conversation_system`, even when every subagent runs a supported model such as Claude Sonnet 5.5.